At a furniture factory, the machine-maintenance database sits behind a Model Context Protocol (MCP) server on the plant network. Nothing outside can connect to it, and the network team would rather not open a port or operate a tunnel. The developer still wants an agent to look up service histories.

Claude Managed Agents (beta) handles this through a self-hosted sandbox. The MCP connector does not fit, because it dials in from Anthropic's side. Instead, the worker, which is the process running tools inside your sandbox, becomes the MCP client. You declare each of the server's tools on the agent as a custom tool, meaning a tool that your own code runs. The worker talks to the server from within the plant network, so the MCP server needs no inbound connectivity from outside it.